An in-house lawyer at a travel-booking company has only an approximate picture of where customers and staff are located. He worries that he must compile exact figures before he can finish setting up his review tool.

Precision isn't required. In Anthropic's product-legal plugin, from the GitHub repository anthropics/claude-for-legal, Part 1 of the `cold-start-interview` skill asks for a "jurisdiction footprint" and adds that "even rough is fine." It has three questions. One asks where the users are: US-only, US + EU, or global. Another asks where the employees and data centers are. The last asks whether any markets drive a disproportionate amount of risk calibration, with examples such as heavy EU exposure, a specific state regime the user watches, or a country with a local regulator the company is in dialogue with.